Roughly sixty seconds of silence, then an error tool result: that sequence is typical of a TypeScript SDK worker in a self-hosted Claude Managed Agents (beta) setup when a call to a wrapped MCP server hangs. It holds when no timeout has been set on the MCP client. What ends the wait is the MCP SDK's default request timeout, the backstop for TypeScript. Python and Go workers rely on a different backstop, the worker's tool call limit of 325 seconds.